**Troubleshooting roster problems in Claude Managed Agents multiagent sessions**

These entries apply to the Claude Managed Agents beta, where a coordinator agent delegates to a roster declared in `subagents.predefined_agents` of its `multiagent_20261001` block. Amazon Bedrock does not take that type.

**Symptom: `agents.create()` or `agents.update()` returns a validation error after a team lead is added to the roster.**
Check whether the new member has its own `multiagent` field set. Only one level of delegation is allowed, and the platform enforces the rule instead of quietly flattening the hierarchy. A member configured with either `multiagent_20261001` or the older `coordinator` type causes the failure. List agents that have no `multiagent` block of their own.

**Symptom: session overrides change the coordinator but not the workers.**
This is the expected behavior. When a session is created with `agent_with_overrides`, which overrides agent configuration for that session, the changes reach the coordinator and its `self` copies. Members referenced by ID always run with their own as-created configuration.

**Symptom: a worker runs an older version than expected.**
Look at how the entry is written. An agent reference such as `{"type": "agent", "id": test_writer.id, "version": 4}` stays on version 4. A reference that omits `version` is pinned to the version that was latest at the time the coordinator was saved. The string shorthand, such as `"agent_abc123"`, references the stored agent's latest version.

**Symptom: there is no roster entry form for an advisor.**
An advisor, a model the agent consults mid-turn, does not belong in `predefined_agents`. It is set through a separate `advisor` member of the `multiagent_20261001` block, written as `advisor: {"type": "enabled", "model": ...}`.